# Design note: rebranding a live Sign in with Claude app

**Context.** Our product uses Sign in with Claude (beta) through a public, live OAuth app in the Claude Console. Our organization isn't invoiced by Anthropic, so changes follow the standard review. The rebrand proposes a new app name, a new logo, and a homepage move from `www.example.com` to `app.example.com`.

**Name and logo.** Each edit saves immediately and returns the app to review. Sign-in usually continues during that time, but users will see our homepage's hostname where the name and logo normally appear.

**Homepage hostname.** This part carries the largest cost. Any addition, removal, or change of the hostname, subdomains and `www.` included, confines sign-in to test users until Anthropic approves it. We would have no quick rollback, because reverting leaves the limit in place. A hostname such as `claude.example.com` is ruled out too: one that contains or imitates `claude` or `anthropic` restricts access to test users.

**Review outcomes.** Even a name or logo change ends in test-user-only access if Anthropic declines it or leaves it unapproved after 14 days. A follow-up edit won't start a fresh 14 days.

**Redirect URIs.** A redirect URI is where the browser lands after sign-in. Adding one to a live app triggers review unless the domain rules exempt it. Before publishing, a URI could sit on another domain. A new one must now be on a proven domain, apart from local addresses such as `localhost`.

**Decision.** We will update the name and logo and keep the current hostname. For future apps, our launch checklist will fix the homepage hostname and register all needed redirect URIs before publishing, since later edits can start reviews and limit sign-in.